**`api.githubcopilot.com` goes on the MCP allowlist**

`api.githubcopilot.com` belongs on the allowlist for MCP servers when you run the example agent from the hosted Accessing GitHub guide on a self-hosted Claude Managed Agents server. That entry is one of two permissions the example takes. The other is separate and more general: for an agent to work in a Git repository, the Git host has to be allowed in the server's settings.